In a marathon-training app, Claude checks race-day conditions through a `get_weather` tool. The weather backend understands exactly two temperature units, yet the developer declared the unit as free text and then wrote a lookup table to translate spellings like "F", "deg C" and "Centigrade".

A Claude API tool parameter with a fixed set of acceptable values should list them with `enum` in the tool's `input_schema`, the JSON Schema that describes its inputs:

```json
"unit": {
  "type": "string",
  "enum": ["celsius", "fahrenheit"],
  "description": "Temperature unit"
}
```

The schema now states the two values the backend accepts, `celsius` and `fahrenheit`. The property keeps its `type` and its own `description` next to the list. An open-ended input such as the tool's `location` string has no fixed set of values, so it stays a plain string with a description.